The risk detection investigation in Claude Managed Agents is what an administrator works through after an agent is flagged. It starts with opening the agent's findings. Next comes reading a finding together with its transcript evidence, then applying the fix that the finding recommends. The work ends with updating the sessions that the agent already has. One case that calls for this procedure is a support triage agent whose session was rated high-risk because the agent obeyed instructions hidden in a ticket.